**Q: One of our agreements has its own definition of "business day". I'd expect that to beat whatever default the renewal-tracker skill applies. Correct?**

Correct. The renewal-tracker skill in the commercial-legal plugin of Anthropic's claude-for-legal repository has a default roll-back that moves weekend and holiday cancellation deadlines to an earlier business day, but it also tells Claude to check the contract's own day-counting rule. The terms to look for are "business day," "received by," "deemed received," "5:00 p.m. [local time]," or a notice-method clause. Where the contract defines "business day" or specifies receipt mechanics, such as certified mail or email with read receipt, that definition controls. Claude is instructed to flag any mismatch between the default roll-back and the contract's rule.